Run is the phase of the openshell-policy design in anthropics/claude-quickstarts that answers "is it held to what we agreed?" for Claude Managed Agents sessions in NVIDIA OpenShell sandboxes. Proposals, the agent's requests for new rules, are off. `policy.yaml` changes only through a reviewed commit that CI proves, and the dispatcher proves every sandbox. Before Run begins, after the Discover phase, a person freezes the policy and narrows the ceiling (the signed maximum access) to fit.